A radio station's developer has an hourly chart of Claude usage split by the `show` label that producers put on chats. Adding a column for the project makes the request fail with a `400` error.

On the Claude usage and cost endpoints (beta, header `analytics-usage-cost-2026-08-24`), chat and session tags are grouped with `tags.claude_apps[<key>]`. Pairing that with `claude_project_id` requires `time_bucket_width` to be `1d` or not set. The parameter is `timeBucketWidth` in Java and PHP, and `TimeBucketWidth` in C# and Go. This daily version fits the rule, with `ending_at` also required because the width is set:

```
group_by[]=tags.claude_apps[show]&group_by[]=claude_project_id&time_bucket_width=1d
```

Apart from this rule and a separate one for combining it with other tags, the tag follows the project tag grouping limits. The original hourly chart, with one tag alone, is therefore allowed for up to 3 days.